Reviewing shell history before an upgrade, a new hire at a language-tutoring app spots a `cma-server-admin` command with a long `sk-ant-oat01-` string where an ID belonged. A teammate shrugs: the next release of self-hosted Claude Managed Agents will make it moot.

Upgrading won't neutralize it. A secret that an earlier release exposed stays valid until someone replaces it. That string is an environment key, and when `cma-server-admin` was given one in place of an ID, the key might have landed in the server log.

The fix doesn't depend on the upgrade and can be done beforehand. Search your logs for environment keys, which have the form `sk-ant-oat01-...`, and replace each environment key that turns up. The documentation in the new release's archive covers what else to check after a leak.